A museum's communications officer has an idea for a short animated announcement of a new exhibition. He wants to describe it in words, get a real animation back, and still be able to adjust it himself before exporting.

The Jitter connector, listed in the Claude marketplace, covers that sequence. Jitter is a motion design platform, and the connector brings Claude into the user's Jitter files so that ideas and context can become on-brand motion videos. The listing describes three stages. First, the officer writes a prompt and gets a real, editable animation. Next, he polishes it in Jitter's timeline. Last, he exports it. Because the result is an editable Jitter file, his adjustments happen in Jitter itself. To start, he adds the connector to Claude and signs in with a Jitter account.